A front-end contractor named Tomás is tagging inputs on an investment questionnaire and needs to know which attribute values mark "always hidden" and which mark "hidden unless the customer agrees."

The Zoom plugin in Anthropic's knowledge-work-plugins repository shows both in the progressive masking example of its Form Completion Assistant use case, written for the Zoom Cobrowse SDK. Tier 1 fields, never visible to the support agent, match `.pii-mask, [data-privacy='full']`. Tier 2 fields, masked by default and unmaskable with consent, match `[data-privacy='optional']`.

```javascript
const tier1Fields = ".pii-mask, [data-privacy='full']";
const tier2Fields = "[data-privacy='optional']";

const settings = {
  piiMask: {
    maskType: "custom_input",
    maskCssSelectors: tier1Fields,
  }
};
```

One detail matters before Tomás copies this: the example passes only `tier1Fields` as `maskCssSelectors`. The `tier2Fields` string is defined but never placed in the settings, so this snippet alone does not hand the Tier 2 selectors to the SDK.